**What can I do myself about "The Claude Platform organization on this account is already managed under another Verification Portal profile"? I'd prefer to avoid opening a ticket.**

Sign in as an admin of that Claude Platform organization. The Verification Portal shows this message when you click **Refresh** on a linked cloud account (an AWS account, Google Cloud project, or Azure subscription) and the refresh doesn't link the Claude Platform organization on that account. An admin sign-in is one of the two remedies for it.

The admin role has to be in the organization that the message refers to, meaning the Claude Platform organization on the cloud account. If signing in that way isn't possible for you, the other remedy is to contact Anthropic support at https://support.claude.com/en/articles/9015913-how-to-get-support.